# Availability card: event deltas for Claude Managed Agents

**What the feature does.** An agent's response text reaches the session event stream by default as buffered `agent.message` events, each emitted after its model request completes. Event deltas add two preview event types, `event_start` and `event_delta`, so an application can render that text progressively during generation.

**Whether you must adopt it.** No. The buffered events form a full and correct stream by themselves, so a client may disregard previews.

**Status.** Beta, with the header `managed-agents-2026-04-01`.

**Platforms, all in beta.**

- Claude API
- Amazon Bedrock
- Claude Platform on AWS
- Claude Models on Google Cloud (Anthropic managed)

**Data retention.** Event deltas are not ZDR-eligible; self-hosted Managed Agents under Legacy ZDR are the one exception. A session holds state, and its transcript persists until you remove it.

**Supported models.**

| Family | Model identifiers |
| --- | --- |
| Fable | `claude-fable-5-2`, `claude-fable-5-1`, `claude-fable-5` |
| Mythos | `claude-mythos-5-2`, `claude-mythos-5-1`, `claude-mythos-5`, `claude-mythos-preview` |
| Opus | `claude-opus-5-6`, `claude-opus-5-5`, `claude-opus-5`, `claude-opus-4-8`, `claude-opus-4-7`, `claude-opus-4-6`, `claude-opus-4-5-20251101` |
| Sonnet | `claude-sonnet-5-6`, `claude-sonnet-5-5`, `claude-sonnet-5`, `claude-sonnet-4-6` |
| Haiku | `claude-haiku-5-5`, `claude-haiku-4-5-20251001` |

Two of the twenty identifiers carry a date suffix, `claude-opus-4-5-20251101` and `claude-haiku-4-5-20251001`, so copy those in full when comparing your agent's model against the table.